**Q: A notice about telemetry not being exported popped up once in Claude Code and never came back. I figure it sorted itself out?**

Don't count on it. Claude Code shows that warning as a terminal notification only once per interactive session, so its absence afterward doesn't show a recovery. It appears when the `otelHeadersHelper` script, which supplies headers for OpenTelemetry export, fails or prints output that doesn't meet the script requirements:

```text
otelHeadersHelper failed; telemetry is not being exported. See /status: exited 1: token service unreachable
```

For as long as the script keeps failing, exports fail and your telemetry backend receives nothing from the session. The text after `See /status:` says what failed.